`/ip-legal:cease-desist --receive` triages a cease-and-desist letter that the user received; it is one of two modes of the cease-and-desist skill in the ip-legal plugin of Anthropic's claude-for-legal repository. If the outcome, based on the triage recommendation and the user's confirmation, is to comply with the letter or to ignore it, the skill tells Claude to do three things: log the decision in the matter history, issue or confirm the legal hold, and close the triage record.